**Connection & authentication section of a Claude directory listing**

Connection & authentication is a section on a listing's submission detail page in the Claude directory developer portal (claude.ai/directory/manage). A connector author uses it to change how users sign in to a directory-listed remote MCP server, including the OAuth client ID and secret that Anthropic holds. The section shows either an Edit authentication button or an Author authentication button, and the author clicks whichever one is present.